Printing both Claude's thinking and its answer from Java means walking the response one block at a time. For each block, check whether it carries thinking and print `t.thinking()`, then check whether it carries text and print `t.text()`. The Claude Java SDK supplies these blocks as `ContentBlock` objects through the message's `content()` method.

```java
Message response = client.messages().create(params);
for (ContentBlock block : response.content()) {
    block.thinking().ifPresent(t -> System.out.println("[thinking] " + t.thinking()));
    block.text().ifPresent(t -> System.out.println(t.text()));
}
```